In some Claude Code sessions, the main conversation lacks `WebFetch` while a subagent started with the Agent tool can call it directly. Forks and agent team teammates are in the same position as the main conversation and have no such tool either. This split occurs in sessions where Claude reads web pages through the built-in `web-fetch` subagent.